# How to Review an Android Video SDK App Against the Zoom Plugin's Design Guidance

The Video SDK skill of the partner-built Zoom plugin, published in Anthropic's knowledge-work-plugins GitHub repository, gives four design rules for Android apps that use the Zoom Video SDK. Each rule can be turned into one review step.

1. **Find where tokens are created.** The guidance reads, "Keep token creation strictly backend-side." If the Android app creates its own token, it departs from this rule, because that work belongs on the server.

2. **Locate every SDK call.** The plugin says to keep Zoom Video SDK calls in a session controller or ViewModel boundary, meaning the component that stands between the UI and the SDK. An SDK call made directly from UI code falls outside that boundary and should move into the controller.

3. **Check what updates the screen.** According to the guidance, the UI should be driven from the SDK's event streams. The stated reason is to avoid stale participant state, which is a view of the participants that is no longer current.

4. **Look at how the session changes state.** Three actions are named: join, start-media and leave. The plugin's advice is to treat each one as an explicit state transition, so a reviewer should be able to identify the change of state that each action represents.

The first step concerns the division between app and backend. The other three concern the Android app itself: where SDK calls live, where the UI gets its information, and how the session's progress is modeled.